**Q: Every so often my Claude Code turn dies with `Socket is closed` and nothing retries. I assume resending by hand is all I can do?**

Update first. The error means the connection carrying a streaming response closed while the response was still arriving. Before v2.1.214, Claude Code didn't retry this failure, so the turn stopped with that error. Move to v2.1.214 or later, then send your message again:

```bash
claude update
```

After the update, Claude Code retries the request, keeps what Claude produced, or ends the turn, depending on how far the response got. If turns keep failing behind the same proxy, work through the "Unable to connect to API" checks, such as `curl -I https://api.anthropic.com`, and review your proxy setup.